Anthropic's Corporate CLA (Contributor License Agreement) is the agreement meant for employers whose staff contribute to the Anthropic SDK for Rust. According to the project's contributing guide, it comes into play when a person is contributing on behalf of their employer and that employer may have rights in the contribution. In that case the employer should sign it. Arrangements are made by contacting opensource-cla@anthropic.com.